One Sunday in autumn, branch managers at a car-rental firm found two copies of the fleet-mileage summary. The agent that writes it is set for 1:30 AM New York time, and the clocks had gone back that night.

Scheduled deployments in Claude Managed Agents (beta, `managed-agents-2026-04-01`) create a session whenever the cron expression matches the literal wall clock of the chosen timezone. A local time that occurs twice on the fall-back day fires twice. The opposite happens in spring: a time that does not exist on the spring-forward day, such as 2 AM, is skipped, so shifting the job to 2:30 would swap a duplicate for a gap.

When missed or repeated runs are unacceptable, the choices are UTC or a time outside the 1-3 AM local window. The firm picked 4 AM:

```json
{"type": "cron", "expression": "0 4 * * *", "timezone": "America/New_York"}
```